**Users like the answers but hate the wait**

*Our Claude-powered assistant feels slow. A teammate says evals measure correctness, so an eval loop can't help with response time. True?*

Your teammate has the scope too narrow. Hill-climbing on an eval, started with `/claude-api hillclimb`, moves a number of your choosing against a fixed eval. Raising the quality score is the usual goal, but the workflow is used just as often to bring latency or cost down. One condition comes attached: quality has to hold while the other number falls. A faster app that scores worse has not met the goal. Each round works the same way whatever the target is: run the eval, read the failures, change something in the codebase and run it again.